Zero data retention, abbreviated ZDR, is something that a Claude Platform feature may or may not be eligible for. The beta feature that shows Claude's brief notes between tool calls as a status line is eligible, though Covered Models are subject to restrictions. That feature is progress updates, displayed through the Messages API with the `"updates"` value of `thinking.display` on select models.